**A change meant to shorten replies, and a token column that stays flat**

Imagine a hill-climb round whose change should reduce output length, yet the output-token column has not moved. In `/claude-api hillclimb`, the claude-api skill's eval loop for Claude apps, a column that contradicts the change's prediction is not read as a finding. Neither is a `0.0s` latency, a `$0.00` cost, or result rows missing their `latency_s` or `usage` fields. Each of these symptoms is treated as a runner bug, a fault in the program executing the eval.